**I'm new to this. We subscribed to Claude Models on Google Cloud, the Anthropic managed one, and I have to tell Claude Desktop which Google project that is. Where does it go?**

Use `inferenceAnthropicGoogleCloudProjectId` in the managed configuration of Claude Desktop on 3P, the third-party deployment of the desktop app. The app calls it "Google Cloud project ID". It is a string, available since version 19.9903.0, and it names the Google Cloud project that is subscribed to Claude Models on Google Cloud (Anthropic managed). Set in an MDM (device management) profile, the local configuration file or the Enterprise Admin Console, the value needs no approval. A value from a bootstrap server by default applies only after the user approves it, unless machine-scoped device management set that server's address.